**Exercise: explain five `400` responses from the Claude Tag API**

Each request below went to the Claude Tag API (beta header `experimental-claude-tag-2026-10-21`, Claude Enterprise organizations only) and was refused with `400`. `reply_mode` sets how Claude takes part in a Slack channel, and `environment_id` sets where sessions run. Name the cause and the expected `error_code`.

1. An update to a channel holds `"reply_mode": {"type": "mentions"}`.
2. An update to a workspace holds `"reply_mode": {"type": "mention_only"}`.
3. An update sends `{"type": "always_awake"}` to a channel that stores `automatic`.
4. An update tries to clear the environment of a workspace on a restricted pool, a self-hosted runner pool that only some members may use.
5. A request sets up a channel and names a restricted pool as its environment.

**Answers**

1. `mentions` is an unknown `type`. A plain string or an object with no `type` fails the same way, on a channel or a workspace. The response has no `error_code`.
2. Workspaces don't store a reply mode. Their JSON always shows `null`, sending `null` changes nothing, and every other value is refused. Again there's no `error_code`.
3. The mode is valid, so the likely cause is that `always_awake` isn't available in that channel. `thread` can be refused likewise, being unavailable to some organizations and channels. A channel that already stored the mode would not have returned this `400`. No `error_code` appears.
4. The code is `runner_pool_restricted`, which covers changing or clearing the environment of a level on a restricted pool, and also putting a level on one.
5. The pool rule caused the refusal, but the request set the channel up, so the code is `slack_channel_set_up_settings_refused`. A refused reply mode in such a request gets that code too.